Multiagent sessions in Claude Managed Agents (beta) let one coordinator agent delegate work to other agents, each running in its own thread with a separate context. Three kinds of work fit them well. Research across several sources can proceed in parallel. Large amounts of material can be read by subagents without filling the coordinator's context. Specialist roles can each get a narrow prompt and tool set, so that no single agent has to carry every tool.